**Looking for a worked case of reasoning between tool calls**

A developer may understand Claude's thinking and tool use separately and still want to see them joined in a working program, with reasoning in the gaps between calls that survives from one conversation turn to the next. Anthropic shows this on Claude Platform with a small agent for inventory work. The example to look for is named "Build an agent that thinks across tool calls".